The Claude Tag API is a beta feature with the beta header `experimental-claude-tag-2026-10-21`, and only Claude Enterprise organizations can use it. Its read-only mode rules determine which changes that people make by hand in claude.ai and Slack are refused and which are allowed while Claude Tag read-only mode is on. Rank gives no exemption: a change that the rules refuse is refused for an organization owner too.